Team and Enterprise plans limit who a Claude chat can be shared with. Users on these plans can't share chats publicly. By default, they can share a chat only with other members of the same organization. An admin can widen this by allowing users to invite specific people from outside the organization, which adds named invitees rather than public sharing.